**`make test` and `npm test` as single verification targets**

A single target such as `make test` or `npm test` gives Claude one command for verifying its work. Claude Academy's AI-native SDLC playbook recommends creating such a target whenever checking the work currently takes a sequence of commands and some knowledge of the environment. The target must exit non-zero on failure. Each command is then listed in the Commands section of CLAUDE.md, the file that holds instructions for Claude, together with an example of what a healthy output looks like.